Source data verification (SDV) is the check in which a clinical trial monitor compares data in the electronic case report form (eCRF) with source documents for accuracy, completeness and consistency. The clinical-trial-protocol skill in Anthropic's `anthropics/life-sciences` repository calls for two levels of it. Key data points, namely the primary endpoint, serious adverse events (SAEs), eligibility and informed consent, get 100% SDV. Other data points get targeted SDV on a sample of participants.